**Three conditions for a loaded DataFrame to survive into the next request**

For a pandas DataFrame held in memory to still exist on the next Claude API request, the Python interpreter state of Claude's sandbox must persist. That takes three things together: the request sends back the container ID from the previous response, programmatic tool calling is used, and the code execution tool's `type` is `code_execution_20260120` or later. Container reuse with the older `code_execution_20250825` preserves created files, without interpreter state. On Claude Haiku 4.5, programmatic tool calling and REPL state persistence aren't available under any tool version.